**Sending a web search result as input (Claude Messages API)**

A web search result supplied as input to the Claude Messages API needs its type plus the strings `encrypted_content`, `title` and `url`, while `page_age` may be left out, given as a string or set to null:

```
type: "web_search_result"
encrypted_content: string
title: string
url: string
page_age: optional string or null
```

This input shape is `WebSearchResultBlockParam`. Its counterpart, in which `page_age` is a string or null but is not marked optional, is `WebSearchResultBlock`.